`anthropic-version` and `anthropic-beta` are required headers on every request to `/v1/organizations/ip_allowlist` in the Claude Admin API, for reads as much as for writes. The feature is in beta, and its header is:

```
anthropic-beta: admin-ip-allowlist-2026-10-22
```

Callers who use the Anthropic SDK (in Python, the methods under `client.beta.organization.ip_allowlist`) or the `ant` CLI do not set the beta header by hand, since those tools send it for them.